Luca owns a twelve-person marketing shop on the Team plan. Freelancers share his Slack workspace, and he wants Claude available only to people who hold accounts in his Claude organization.

The Claude Tag access toggle does this. On Team, it is labeled **Restrict to your organization**, and it sits under **Access** on the **Advanced** tab of **Claude's access > Channels > Slack**. Luca, as Owner, turns it on, and then only Slack users with a Claude account in his organization can use Claude. It is off by default, which lets anyone in the connected workspace use Claude without an account.

One exception matters to a shop that works with clients in Slack Connect channels: on the Team plan, the toggle doesn't always require sign-in in those channels. To require sign-in there too, Luca would also turn Claude off in them.